No errors were logged, yet a furniture rental company's export of staff Claude Code conversations came out a few rows short. The job had stalled in a queue for three days and then carried on from its saved bookmark.

That bookmark was a `next_page` cursor from the Compliance API's local session list, `GET /v1/compliance/apps/sessions/local`, which Claude Enterprise organizations use for sessions on users' machines. A walk through the list should be completed within 24 hours of its start. Past that point the cursor is still accepted, which explains the clean log, but it is re-evaluated against the current retention boundary. Sessions whose oldest retained activity is about to age out of the retention period can then be skipped.

Have the job record when each walk began and restart without `page` once a day has passed. Setting `limit` to 500, the maximum, shortens the walk.